**`client.beta.organization.compliance_settings` (Anthropic Python SDK, beta)**

`client.beta.organization.compliance_settings` is the beta resource in the Anthropic Python SDK for an organization's compliance settings, and it has two methods. `retrieve()` takes no arguments and sends GET /v1/organizations/compliance_settings. `update(**params)` changes the settings with a POST to that same path. Each of the two returns a `BetaComplianceSettings` object.

```python
current = client.beta.organization.compliance_settings.retrieve()
changed = client.beta.organization.compliance_settings.update(**params)
```